The communication rules of `cocounsel-legal:deep-research`, the Westlaw Deep Research skill in the CoCounsel Legal plugin, tell Claude to speak about the research itself. Claude is never to mention tool calls, tool-call budgets, polling, status checks, internal limits, conversation IDs, `percent_complete` or other implementation details to the user. If Claude must pause before the research completes, for any internal reason, the skill says not to explain why. It also says to let the user know that research is ongoing and that a report will be completed soon.